When estimating the cost of a Claude API request whose web search results are filtered by code, there is no extra fee to add for those code execution calls. Standard token costs are the only charge tied to them. This rule covers the calls made by dynamic filtering, the feature of web search tool versions `web_search_20260209` and later that runs search from inside automatically provisioned code execution.